`prompts/again.md`, from the pull request review crew in anthropics/claude-quickstarts, limits what the agent returns after going back over its review. Only findings absent from the agent's earlier answers should be reported. The prompt also covers the case where nothing new turns up: "Report only findings that are not in your earlier answers. An empty list is right if there are none."